Pyvar Arch Compute is a plugin offered in the Claude marketplace. It appears there under two categories, Engineering and Code. The plugin's listing gives its scope as architecture and names the technologies covered: NumPy with Numba JIT, SciPy, Dask, Ray, and task dispatch built on Celery together with Redis.